**Q: If I post a Grafana annotation without naming a dashboard, it becomes global, doesn't it? Also, how do I list annotations?**

Yes, omitting the dashboard makes a global annotation. The grafana-api skill in anthropics/claude-tag-plugins shows this body for `POST /api/annotations`, with `time` in milliseconds and `timeEnd` optional:

```
{"time":<ms>,"timeEnd":<ms opt.>,"tags":[],"text":"...","dashboardUID":"...","panelId":N}
```

To list them, call `GET /api/annotations`. It takes `from` and `to` in millisecond epoch, `type` (`annotation` or `alert`), `dashboardUID`, `panelId` and `limit`. The `tags` parameter is repeatable, and multiple tags are combined with AND. The `limit` defaults to 100, and this endpoint has no `page` parameter.